**"Manage the Claude Platform with Terraform": changelog labels**

"Manage the Claude Platform with Terraform" is the title of a Claude changelog entry dated Dec 3, 2026. It announces the beta of the Anthropic Terraform provider, which manages Claude Platform resources as code. The entry is marked Beta and carries three classification fields: its surface is CLI, its department is Engineering, and its account type is API.